Per-organization throttling of `web_search` is built into the worker behind Claude's Message Batches API. It keeps highly concurrent batch processing from using up the organization's web-search rate limit. Any request that gets throttled is retried by the batch automatically, so developers write no handling for it. The visible cost is time: very large batches that depend on web search might need longer to finish.